# On-Call Handoff: Rejected Requests After the Tool-Description Cleanup

**State at handoff.** Tonight's deploy moved long reference text out of `tools` in our Claude API research agent. New conversations work. Conversations that began before the deploy are being rejected.

**Cause.** Our model runs the preserved-thinking check, which ties each thinking block (the model's earlier reasoning) to the conversation that produced it. Moving content out of `tools` or `system` counts as an edit for conversations in flight. They take one cold cache miss, and where the check is enforced they are rejected until their thinking blocks are dropped. Rejection is the default for an invalid edit. Which models are checked, and what a failure does, changes with releases, so confirm current behavior before acting.

**Ruled out.** The same deploy relocated `cache_control` markers and adjusted `max_tokens` and `tool_choice`. Those three, along with `effort`, sit outside the check. A top-level `effort` or `thinking` change would still have to be treated as starting the cache over, but we made none.

**Preferred fix.** Replay the stored `system` and `tools` bytes to in-flight conversations, and send the new bytes only to new ones.

**Fallback.** We can opt into having the API drop the failing blocks. Both the request field and the response's list of dropped blocks need a beta header. Expect a cost: the blocks are unbilled, yet the messages cache changes from the dropped block onward and the model may think again to rebuild them.

**If misses remain.** Use cache diagnostics where the platform has it. Send a `diagnostics` object on every request, with `previous_message_id` set to `null` first and to the prior response's `id` afterwards. The response's `diagnostics` object names the divergence, with no payload logging. Elsewhere, diff the payloads.